**Worked Example: Matching Release Tasks to Tool Names in the Runway Connector for Claude**

Consider a mobile team that has added the Runway (runway.team) connector to Claude, so that AI agents can reach the team's Runway instance. A release coordinator writes down the tasks ahead and looks for the listed tool whose name matches each one. The matches below go by name.

*Starting a release.* The matching name is `create_release`. Its counterpart for removal is `delete_release`.

*Preparing checks.* For a checklist entry, the coordinator finds `create_checklist_item`, with `get_checklist_item` as the retrieval name. For regression work there are two names, `create_regression_items` and `create_regression_step_checklist_item`.

*Recording a problem.* A tester reports a bug, and the coordinator sees `create_triage_issue` in the tool list.

*Handling a fix.* Four tools in the Runway connector have "fix_request" in their names. Three of them name an action on a fix request: `create_fix_request`, `get_fix_request` and `approve_fix_request`. The fourth, `get_fix_request_form_fields_settings`, refers to the settings of the form fields.

*Signing off or pulling back.* The coordinator notes two names that sound alike. `approve_fix_request` belongs with the fix request tools, while `create_approval` is a separate tool. For rejecting a submission, the listed name is `developer_reject_submission`.

The exercise touches thirteen of the connector's tools: four for releases, five for checklists, regression and triage, and four for fix requests. The order used here is the coordinator's own and is not a sequence that Runway prescribes.